**Q: We enabled web search in Claude for Government last week, and now my analysts grumble that Claude asks permission before every single search. Can that be relaxed, and what happens if I do?**

That prompt comes from **Require approval for each search**, an Integrations setting on the admin portal's **Config** page. It is on by default, and while it is on, Claude needs approval every time it uses web search in Claude Desktop or Claude Code. Switching it off does not force automatic searches on everyone. It hands the decision to each member, who can then choose between approving each search and allowing searches automatically.